A script at a language-learning app gathers flagged conversations for reviewers. It crashes on a missing user field, and it builds file paths from the `wrkspc_` workspace ID that never resolve.

In Enterprise Frontier Safeguards (beta), a Safety Case is Anthropic's request to investigate messages. Each entry in its file's `transcripts` array describes one message:

- `item_id` is the `id` of the Messages API response.
- `user_profile_id` is the user profile that sent the message. Anthropic can leave this key out even if you sent a user profile.
- `object_key` locates the Transcript, a readable copy of the message, in your Case bucket. It is `null` if Anthropic kept no copy, and the object can also be absent.

The folder in `object_key` is the workspace's UUID, or `default` if the messages name no workspace. Use the key as given, and handle missing fields and objects.